**Five roles a workspace member can be given**

A workspace member can be moved to any of five roles through the Claude API. Each role string begins with the prefix `workspace_`: `"workspace_user"`, `"workspace_developer"`, `"workspace_restricted_developer"`, `"workspace_billing"` and `"workspace_admin"`. The chosen string is sent as the value of `workspace_role` in the body of an Update Workspace Member request, for example:

```json
{
  "workspace_role": "workspace_restricted_developer"
}
```